The handover in server-side fallback is the point in a Claude API stream where one model stops and another takes over a refused request. Server-side fallback is a beta feature (header `server-side-fallback-2026-07-01`) that performs this retry inside the same API call. The handover can come partway through the response, after text has arrived. Apps that label responses with a model name, or that log which model wrote each one, should watch for it. It appears in the stream as a content block of type `fallback`, whose `to.model` field names the model that continues.